"Who is responsible for the part that keeps calling the model until the job is done?" A contractor estimating a seed-catalog assistant for a garden supplier needs that answered before she can quote her hours.

That part is the agent loop, and each Claude build path treats it differently. On the Messages API, the developer writes the loop, so the contractor would budget time for building it. The Claude Agent SDK provides the loop ready-made, inside a process the developer operates, so her estimate would cover operating that process instead of authoring the loop. On Claude Managed Agents, Anthropic hosts the loop, along with tool execution and the runtime.

Her quote can therefore have three lines: written by her on the Messages API, supplied by the Agent SDK but operated on her side, or hosted by Anthropic with Managed Agents.